The `last_sync_ended_at` value of a plugin marketplace, such as `2026-09-10T22:15:03Z`, has three possible readings in the Claude Enterprise Plugins API. Normally it is the time the most recent synchronization attempt finished, whether that attempt succeeded or failed. For a connected repository that has not synchronized yet, it is the time the marketplace was created. For a marketplace that is not synchronized, it is `null`. The outcome of the attempt is reported separately, in `sync_status`.